To serve an end customer outside Enterprise Frontier Safeguards (EFS) on Amazon Bedrock, a platform names no Bedrock project in the request. End customers who don't use EFS need no project, only a user profile ID. This project-free request is how a Bedrock platform carries out what Claude Platform instructions describe as using a workspace that has EFS off.